Designing a database table for an agent's replies, Diego needs to know which columns will always have a value and where the reply text and token usage live.

In the TypeScript Agent SDK, a reply is an `SDKAssistantMessage` with `type: "assistant"`. Four other fields are required: `uuid`, `session_id`, `message` and `parent_tool_use_id`, which is typed `string | null` and so needs a nullable column.

The optional fields are `error`, `aborted`, `agent_id`, `timestamp`, `context_usage`, `usage_report`, `user_message_uuid`, `user_message_uuids`, `resume_reason` and `supersedes`.

The content sits one level down. The `message` field is a `BetaMessage` from the Anthropic SDK, with fields like `id`, `content`, `model`, `stop_reason` and `usage`.

```typescript
if (message.type === "assistant") {
  const { id, content, model, stop_reason, usage } = message.message;
  console.log(message.uuid, message.session_id, id, model, usage);
}
```